In the benchmark runs dated September 24, 2026, Anthropic priced Claude Sonnet 5.5 at $2 USD per million input tokens and $10 USD per million output tokens. A cache read, meaning prompt content served from the prompt cache, was priced at the model's current rate of $0.10 USD per million tokens. The launch rate of $0.20 USD was not used. Anthropic applied these rates to the token counts recorded for each run. Cache-read prices differ by model on Claude Platform, so $0.10 USD is specific to Claude Sonnet 5.5.